Tomás runs internal communications and wants Claude to stay quiet in #all-hands, where people keep mentioning it for jokes. He worries that silencing it will also cut off colleagues who message Claude privately.

His Enterprise-plan organization uses Claude Tag, the product behind `@Claude` in Slack, and the right control is the channel's enable switch. An administrator opens the channel's page in Claude Tag admin settings and turns off **Enable Claude Tag in this channel** at the top of the **General** tab. A workspace's page has the matching **Enable Claude Tag in this workspace** switch in the same spot. While the switch is off, Claude doesn't respond to @-mentions there. One-to-one direct messages from members who have connected a Claude account are unaffected. On the Team plan, a single switch on the **Slack** page normally replaces these switches.